**Limiting which plugin marketplaces Claude Desktop users can add**

An admin who wants Claude Desktop to turn away unapproved plugin marketplaces can do it from the Enterprise Admin Console, provided users run version 20.24353.0 or later. The refusal happens when a user tries to add a marketplace in the app. Marketplaces added beforehand remain: the Claude tab still runs their plugins, while Code sessions on that computer skip them. Managed settings on the computer itself can substitute their own lists in the Code tab. The two settings behind this behavior are `strictKnownMarketplaces` and `blockedMarketplaces`, entered in the JSON editor on the console's **Claude Code** page.